Whether you prefer to talk through a new Claude plugin or write its files yourself, claude.ai has an option for it. For a conversation where Claude builds the plugin together with you, choose **Create with Claude**. For an editor and direct control over the files, choose **Create a plugin**. Both are under **Add** on the plugins page (claude.ai/customize/plugins). Building the plugin as a folder that other people install is another route.